Claude Mythos 5.2, Claude Mythos 5.1 and Claude Mythos 5 support task budgets on four platforms: the Claude API, Claude Models on Google Cloud (Anthropic managed), Claude Models on Google Cloud (Google managed) and Microsoft Foundry (hosted on Anthropic). Task budgets are a Messages API beta that sets an advisory token total for an agentic loop. The three models are not listed for the feature on Claude Platform on AWS or on Microsoft Foundry (hosted on Azure).